**Callback port and the Claude Code command-line tool**

**Callback port** is a field in the Claude for Government connector wizard. For a connector (a link to an MCP server) that uses **OAuth (pre-registered app)** and should work in the Claude Code command-line tool, the administrator sets it to the port registered for Claude Desktop. The app's registration with the sign-in provider also needs a second entry, with `PORT` replaced by that same port:

```
http://localhost:PORT/callback
```

One exception applies: a connector that has a tenant ID is not delivered to the command-line tool.